**A timestamp in the system prompt and zero cache reads**

Repeated Claude API requests show `response.usage.cache_read_input_tokens` at zero, although the Python code seems to send the same prompt each time. On inspection, the system prompt includes `datetime.now()`, so its bytes differ on every call, and all content after the timestamp is invalidated. A UUID there would have the same effect. The cause is that prompt caching is a prefix match, in which one changed byte invalidates whatever comes later. Freezing the system prompt, keeping tool order deterministic and placing volatile content carefully are the practices that address it.